**I manage releases. If Claude Code runs in our CI/CD pipeline, how far can it go, and can I tell its actions from an engineer's?**

The governing principle in the AI-native SDLC playbook is that the agent may act up to the production gate and cannot pass it. Three controls enforce that:

- Branch protection turns whatever the agent writes into a PR, with no direct path to main.
- A production deploy hook blocks the release until a named release manager authorizes it.
- Per-environment permission tiers set how much the agent may do before reaching the gate.

As for attribution, every non-interactive run acts under the agent's own identity. The pipeline log therefore separates what the agent did from what the engineer who triggered the run did.